**The `"updates"` value of `thinking.display`**

`"updates"` is a beta value for `thinking.display` in the Claude API. With it set, Claude Fable 5.1's progress updates, the short notes between tool calls about what it just found and what it is doing next, arrive with text in `thinking` blocks. The request must carry the beta header shown below. A client should render each non-empty `thinking` block as a status line.

```text
thinking.display = "updates"
beta header: thinking-display-updates-2026-08-18
```